Airlines use a crew-briefing generator whose backend calls Claude on Amazon Bedrock (bedrock-runtime). One carrier would like its own staff, not Anthropic's, to review what safety monitoring finds, and the vendor's engineer wonders where to begin.

Enterprise Frontier Safeguards (EFS) fits this request. Eligible customers use supported models while their safety data sits in a bucket that the vendor or the customer holds. On Amazon Bedrock, the starting point is the setup steps for Amazon Bedrock, which cover applying for EFS and setting it up. The main setup steps are written for Claude Platform, so they are the wrong place to start.

Support on bedrock-runtime is in beta on the Messages API and covers three models: Claude Fable 5.2, Claude Fable 5.1 and Claude Fable 5. The carrier's briefings have to run on one of them, and the vendor needs Anthropic's approval to offer EFS.